Ingrid is writing a comparison report and plans to run two web-research benchmarks, DeepSearchQA and BrowseComp, with one identical setup. She assumes that Anthropic's published numbers for both were produced under the same conditions.

They were not. The Claude Cookbook of June 25, 2026 stated that the latest Claude model card at that time reported DeepSearchQA without compaction. That model has a 1M-token context window, so a task with a 1M budget fits in one window. BrowseComp was reported with compaction at a 3M total budget.

Compaction is the beta feature of the Claude Messages API that summarizes a long history so the agent can continue, set through a `compact_20260112` edit in `context_management`. The total budget is `task_budget.total` in `output_config`. To mirror the card's BrowseComp conditions in Python, Ingrid enables compaction and sets `"task_budget": {"type": "tokens", "total": 3_000_000}`.